**WinForms, WPF and Avalonia in the Zoom Video SDK Windows guide**

WinForms plus C++/CLI, WPF plus C++/CLI, and Avalonia are the three .NET entries in the decision matrix of the Zoom plugin's UI Integration Guide for Zoom Video SDK Windows, found in Anthropic's knowledge-work-plugins repository. C++/CLI is the wrapper layer that bridges the native C++ SDK and C#. WinForms plus C++/CLI is recommended for an existing WinForms app, where the integration is natural. WPF plus C++/CLI is recommended for a modern .NET UI because it offers XAML and data binding. Avalonia, described as WPF-like but cross-platform, is an option to consider for cross-platform .NET.